An Etsy seller may wonder why a listing is not found, or want it audited, scored, reviewed or checked without having it rewritten. For one listing at a time, the Claude marketplace plugin SEO Optimize Listing for Etsy has a skill that examines the SEO and explains what to fix first and why. The skill is called check-listing-seo.